**Getting permission to try an MCP tunnel**

Before installing any tunnel containers for a Claude Platform project, fill in the access request at `claude.com/form/mcp-tunnels`. That request is needed because the feature, MCP tunnels, is still in research preview on Claude Platform. Teams working in Claude Enterprise should look for the separate material called "MCP tunnels in Claude Enterprise", since the Claude Platform Docker Compose instructions point Enterprise readers there.